The attached service account is the identity that the SDK client for Claude Models on Google Cloud (Anthropic managed) uses automatically when a workload runs on Google Cloud. Compute Engine, GKE, and Cloud Run are examples. The client reaches it through Application Default Credentials (ADC), which apply when no token provider or credentials object is passed. Workload Identity Federation and service account impersonation are supported as well, and you configure them as you would for any Google Cloud API.